**Q: My latest change gained four eval cases on our Claude app, but two runs of the same code also differ by about four. Can I call it a win?**

A: You can't. This is the "variance" bucket in the failure categorization of the Claude API eval hill-climbing workflow (`/claude-api hillclimb`). It applies when pass/fail flips between identical-code runs are as large as the round-over-round delta, and it means that you're at the noise floor on this lever, the thing you've been changing. From here the workflow reports the best result so far and offers two ways forward. One is to raise the number of reps (repeated runs), which tightens a variant's interval; add reps to the baseline too for a fair comparison. The other is to change target.